`COOKBOOK_RECORDS_DIR` is an environment variable that chooses where the knowledge-wiki quickstart in anthropics/claude-quickstarts writes its run records. Otherwise the records go under the system's temporary directory, at `/tmp/knowledge_wiki-<uid>/runs/`, which only the user can read. The quickstart never writes them into the repository, because the records hold the contents of the documents that were processed.